**The result message and its `subtype` (Agent SDK streaming input)**

A result message is what Claude sends at the end of each response in a Claude Agent SDK streaming-input session, which is a session kept open to receive several messages. Its `subtype` field reports how the response ended, with values such as `success` or `error_during_execution`. TypeScript code identifies it by `message.type === "result"`, and Python code checks for the `ResultMessage` class:

```typescript
if (message.type === "result") {
  console.log(`Response finished: ${message.subtype}`);
}
```

```python
if isinstance(message, ResultMessage):
    print(f"Response finished: {message.subtype}")
```